**How Claude Code subagents work**

A subagent in Claude Code is an isolated assistant that takes on a task delegated from the main conversation. What sets it apart is where the work happens. The main conversation has its own context window, and a subagent does not carry out its task there. It works separately, in a context window of its own, and reports back with a focused summary.

Delegation follows three stages:

1. Claude Code spins up a separate context window for the subagent.
2. Inputs for the task flow into that window.
3. A summary comes back to the main conversation.

The benefit comes from the third stage. Because the subagent returns just the information needed from the delegated task, the main context window stays clean and the conversation stays focused on what the person is trying to accomplish. The task itself is carried out in the subagent's window, and the main conversation receives the result.

This arrangement explains why subagents are one of the most practical ways to get more out of longer Claude Code sessions. A developer who has been working with Claude Code for a long stretch can hand a task to a subagent, let it run in isolation, and continue the main conversation with only the returned summary added to it.